The head of a small advisory team is browsing for a market data add-on for Claude. Before suggesting one to colleagues, he wants to know what work it is intended for and what is claimed about the quality of its numbers.

The listing for the FMP plugin in the Claude marketplace addresses both points in one sentence: "Elevate your financial analysis and investment research with trusted, institutional-quality data." The intended uses are therefore financial analysis and investment research. The words "trusted" and "institutional-quality" are the listing's own description of FMP's data, so when he passes them to his team he attributes them to the listing.

He can also report what the listing says FMP provides: real-time and historical financial data, delivered through a suite of tools.